For some Zoom app types, the token carries every scope that was configured ahead of time in Zoom Marketplace. The developer opens the app at marketplace.zoom.us, goes to its "Scopes" tab, picks the Classic or Granular scopes it requires and clicks "Continue". This setup at app creation applies to S2S OAuth and Chatbot apps, as described by the Zoom plugin in Anthropic's knowledge-work-plugins repository.